**Q: We have long-lived Claude Managed Agents sessions in production. If I toggle `workflows` on the agent definition, do they all change behavior mid-flight?**

They don't. A session takes a copy of the dynamic workflows setting at the moment it is created, and later edits to the agent leave that copy untouched. This holds in both directions. A session created with `workflows` enabled keeps it after you disable it on the agent, and one created with it disabled doesn't gain it.

Sessions you create after the update copy the setting then. In Python:

```python
session = client.beta.sessions.create(
    agent=agent.id,
    environment_id=environment.id,
)
```

The `workflows` setting lives in a `multiagent` block of type `multiagent_20261001`. Managed Agents is in beta, and that type isn't available on Amazon Bedrock.